Members of an astronomy club dictate their observing notes, and a Java app has Claude turn them into log entries. The system prompt has grown a glossary explaining that "seeing" refers to air steadiness, and it falls out of date whenever a field is renamed.

Those explanations can live on the class. With structured outputs, the Claude Java SDK derives a JSON schema from a class, and Jackson annotations enrich it. `@JsonPropertyDescription` describes one field or getter method, while `@JsonClassDescription` describes the class as a whole.

```java
import com.fasterxml.jackson.annotation.JsonClassDescription;
import com.fasterxml.jackson.annotation.JsonPropertyDescription;

@JsonClassDescription("One telescope observation from a single night")
static class Observation {
    public String target;

    @JsonPropertyDescription("Steadiness of the air, or 'unknown' if not mentioned.")
    public String seeing;
}
```

A description can also define a stand-in value, as in `@JsonPropertyDescription("The year the person died, or 'present' if the person is living.") public String deathYear;`.